Canonical datasets are the fix Anthropic's data team recommends for concept-to-entity ambiguity, the situation where an analytics agent cannot tell which table or metric a business concept refers to. In its June 3, 2026 article on self-service analytics with Claude, the team describes them as a small set of single source-of-truth datasets that are clearly owned, consumption-ready and discoverable. Once they exist, near-duplicates should be aggressively deprecated. Physical rollups and caches still matter for cost and performance, the team says, but they should derive mechanically from the canonical models instead of standing beside them as alternatives.